**Finding leftovers written for older models with Claude Code**

Text and code tuned for an earlier model can linger in two places, and Claude Code has an audit for each. Where the leftovers are wording, meaning instructions inside prompts, skills or tool descriptions, run `/claude-api prompt-audit` (from v2.1.221). Where they are code in the agent harness, such as context management, run `/claude-api harness-audit` (from v2.1.335). In either case Claude flags what it finds and presents the suggested changes in diff form. The two audits are workflows of the bundled `/claude-api` skill.